A practice manager at an orthopedic clinic has seen many refusal letters that give a three-word reason and nothing else. Her staff cannot tell from them what the request lacked. She asks a contact at the health plan whether its new drafting tool will do the same.

The plan uses the Prior Authorization Review skill from Anthropic's anthropics/healthcare GitHub repository. Its Decision & Notification subskill, which drafts the provider notification letter, tells Claude that denial reasons must be specific. Claude is to cite the exact criteria that were not met, with references to the policy they come from. The subskill names "not medically necessary" as an example of a vague denial reason that should not be written.

A denial drafted under those instructions should therefore say which criteria the request failed and which policy contains them. The letter remains a draft that needs human clinical review before finalization.